`"drop_block"` tells the Claude API to discard thinking blocks that fail the Claude Opus 5.6 prefix check, which detects changes to `system`, `tools`, or messages before a returned block. It serves running conversations with an edit that can't be avoided, such as a changed tool definition. The request succeeds but loses the reasoning in the dropped blocks, and output tokens can rise, so treat the setting as a stopgap. The alternative is to finish the conversation on the current model without the migration changes.